**HIPAA configuration and Claude Code cloud sessions**

*Which parts of Claude Code cloud sessions work in an organization that has the HIPAA configuration applied?*

`/web-setup` doesn't. That is the Claude Code CLI command that connects GitHub for cloud sessions by sending your GitHub CLI token to your claude.ai account, and users in an organization with the HIPAA configuration applied can't use it.

Cloud sessions, which run Claude Code on cloud infrastructure, are a separate question. An Owner can turn them on once the unified HIPAA configuration is applied to the organization. To learn where your organization stands, ask an Owner two things: whether the unified HIPAA configuration is applied, and whether cloud sessions are turned on.